Building the content of a non-beta Claude API request in Java can involve text blocks, tool use blocks, tool result blocks and a marker for a cached block. The Anthropic Java SDK names these `TextBlockParam`, `ToolUseBlockParam`, `ToolResultBlockParam` and `CacheControlEphemeral`, alongside `ContentBlockParam`. They need no package of their own: each is imported from `com.anthropic.models.messages`, next to `Message` and the non-beta `MessageCreateParams`. Code that returns a tool result and marks a cached block would import, for example:

```java
import com.anthropic.models.messages.ToolResultBlockParam;
import com.anthropic.models.messages.CacheControlEphemeral;
```